**HIPAA readiness is on. Still 6 years of local sessions?**

*I've heard that Compliance API local session content is stored for 6 years. Our Claude Enterprise organization has HIPAA readiness enabled. Same number for us?*

No. The 6-year default does not apply to organizations with HIPAA readiness enabled. Captured content from local sessions, which are the sessions that run on users' machines, is stored for 30 days from capture.

Your custom conversation retention period matters only when it is shorter than that: a shorter period takes over from the 30 days, while a longer one does not extend storage. Retention applies to each captured Claude API call individually, so a long session loses its oldest calls first and stops being returned once all of them have aged out. Schedule any transcript export to run within that window.